Noise near ±1.4 on the train mean is what rescoring a fixed artifact showed in one eval climb on a Claude-powered app. Regenerating the artifact told a different story: with an identical prompt, three builds landed ~7 points apart end to end. Differences between builds were several times larger than differences between rescores, and none of the prompt edits could be separated from the default. The cause was that all edits had been judged against a single baseline build, which hid the build variance of the generated artifact.